An analyst who needs to read cases and transcripts in an Enterprise Frontier Safeguards (EFS) bucket gets access with no change to the CloudFormation stack. The scope should be `transcripts/`, `review-cases/`, `review-responses/`, `review-summaries/` and `review-notices/` only, because the bucket's KMS key also protects retained data in other folders. The analyst's own IAM policy carries `kms:Decrypt` on the key, `s3:GetObject`, and `s3:ListBucket` with an `s3:prefix` condition. Viewing earlier versions adds `s3:ListBucketVersions` and `s3:GetObjectVersion`, limited the same way.